Imagine an invoice-processing agent on Claude Managed Agents (beta) whose background workflow runs should use only an extractor agent built earlier. By default the workflow could add agents it defines, so that ability has to be switched off and the extractor listed, since an empty list would earn a 400. The resulting member of the `multiagent_20261001` block, a type Amazon Bedrock does not accept, is `workflows: {"type": "enabled", "predefined_agents": [...], "inline_agents": {"type": "disabled"}}`, with one or more agents in `predefined_agents`.